**Async tools, Managed Agents, AWS: which models?**

Eleven models are supported for async tools in Claude Managed Agents on Claude Platform on AWS, where the feature is in beta. From the Fable family, you can use Claude Fable 5.2, Fable 5.1, and Fable 5. The Opus choices are Claude Opus 5.6, Opus 5.5, Opus 5, and Opus 4.8. For Sonnet, there are Claude Sonnet 5.6, Sonnet 5.5, and Sonnet 5. Claude Haiku 5.5 completes the list.

With one of these models, you can create a session with async tools turned on, so the agent keeps working and answering messages while its tool calls run. No Claude Mythos model appears in the AWS list.